Plan format, storage and spending limits are where a small multiagent prototype falls short of real workloads. In Claude's Python orchestration mode example, the Workflow tool accepts plans only as a flat subtask list, the journal lives in a local JSON file, and subagents are limited per Workflow call. Each gap has its own typical fix. The plan format gains sandboxed orchestration scripts, the file gives way to durable journaling, and session-wide counting arrives through budget enforcement.